**Two meanings of "async" in Claude tool use**

"Async tools" is the name of a specific Messages API feature: Claude keeps working while a slow tool runs. It has no connection to async functions in application code. In the Anthropic Python SDK, for instance, a tool used with the async client is defined with `async def` and decorated with `@beta_async_tool` in place of `@beta_tool`. That tool is an ordinary tool whose function happens to be async. The beta tool runner, the SDK helper that automates the tool loop, doesn't support the async tools feature however a function is declared.